# Code review: a Claude Code subagent file that doesn't do what its author expects

The author wants a Claude Code subagent that never prompts, never edits files and uses only the two skills it lists.

```yaml
---
name: code-reviewer
description: Reviews code for quality and best practices
tools: Read, Skill
permissionMode: bypassPermissions
skills:
  - api-conventions
  - verify
memory: project
---
```

**On `permissionMode`.** `bypassPermissions` skips permission prompts, but a subagent gets that mode only when the main conversation is already in it. With the main conversation in `default` or `dontAsk`, a subagent normally runs in the mode it sets, and this value is an exception: in Claude Code v2.1.267 or later the subagent keeps the main conversation's mode. Under `default`, that means it prompts for permission.

**On `verify`.** This entry won't be preloaded. Skills with `disable-model-invocation: true` are ineligible, and that includes the bundled `/verify` skill, since preloading draws only from skills Claude can invoke itself. Remove the line. Also make sure `api-conventions` exists and is enabled, because Claude Code skips a missing or disabled skill and records a warning in the debug log.

**On limiting skills.** The `skills` list is not an allowlist. It chooses what is preloaded, while the Skill tool still lets the subagent discover and invoke project, user and plugin skills. Dropping `Skill` from `tools`, or adding it to `disallowedTools`, stops skill invocation altogether.

**On `memory`.** The `tools` line omits Write and Edit, yet enabling memory makes Claude Code add Read, Write and Edit. These tools work outside the memory directory as well, which conflicts with the goal of never editing files. List each unwanted tool in `disallowedTools` to take it away.